An engineering manager keeps watching her team hand a request straight to an AI agent and get back code nobody agreed on. She wants to read how another company put a review step in between. Anthropic published such an account on May 27, 2026: "How CodeRabbit used Claude to build an agent orchestration system," part of its series "How startups build with Claude," which highlights how startups are transforming their industries with AI. The article describes a layer that CodeRabbit, an AI code review platform, built on Claude. The layer sits between a coding request and a coding agent, and it produces a structured coding plan that the team can review before any code is generated.